**Q: Since the MCP Inspector TUI is terminal-based, it should be ideal for our headless CI pipeline, shouldn't it?**

Use the Inspector's CLI for that instead. The MCP Inspector TUI is an interactive interface that needs a real TTY (a terminal device) with raw-mode support, and it will not run usefully in a headless CI job.

The TUI is meant for a person exploring a server's tools, resources and prompts from a keyboard, for example on a remote host over SSH, in a locked-down environment, or simply when you prefer to stay in the terminal. For automated checks where no such terminal exists, the MCP Inspector CLI is the client to run.